# Decision guide: retry, check first, or start over in Claude Code?

Several Claude Code errors end with another attempt, but they differ in what has to come before it. This guide covers four of them. A cross-session message, mentioned below, is a message sent from one Claude Code session to another.

| What you see | What to do before the next attempt |
| :- | :- |
| `that session has not exited, but the connection to it was refused` | Let some time pass, then have Claude try again. |
| `Not confirmed: <name> may still get it` or `Timed out partway: <name> probably didn't get it` | Look in the receiving session for the message. |
| `EBUSY: Windows couldn't save the file` | Close every program that has the file open. |
| `can't be verified and was not run`, `Claude can't use tools in its working folder` or `Claude couldn't use a tool in its working folder` | If it recurs, start a new session where the message suggests. |

**Wait** when the connection to a session that hasn't exited was refused. The only fix is a later attempt.

**Check first** when a cross-session message is unconfirmed or timed out partway. The recipient might have it already, so inspect that session before asking Claude to resend.

**Clear the obstacle** when Windows couldn't save a file. Once the other programs are closed, ask Claude to make the edit again.

**Start over** when the working-folder or verification messages keep appearing. The message itself suggests the place for the new session.